`tool_use_id` and `custom_tool_use_id` identify the call that your client is answering in a Claude Managed Agents (beta) multiagent session. The first goes on a `user.tool_confirmation` event and the second goes on a `user.custom_tool_result` event. When the call came from a subagent, the server delivers the response to that subagent's session thread automatically. In the SDKs, Java spells the fields `toolUseId` and `customToolUseId`, PHP uses `toolUseID` and `customToolUseID`, and C# and Go use `ToolUseID` and `CustomToolUseID`.